Hoping to compare the behind-the-scenes instructions used in Cowork and in Claude Code, a prompt tinkerer at a board-game publisher opens the first message of several exported transcripts. Each one holds a bracketed notice.

The Compliance API, available to Claude Enterprise organizations, never returns the system prompt of a local session (a session on a user's machine). The messages endpoint puts a marker in its place, normally once per session:

```json
{
  "type": "compliance_local_session_message",
  "id": "clsm_01J4KpLmNoPqRsTuVwXyZaBa",
  "role": "user",
  "model": null,
  "created_at": "2026-07-09T14:02:11Z",
  "provenance": {"type": "synthetic_marker"},
  "content": [
    {"type": "text", "text": "[system prompt content not shown]", "truncated": true}
  ]
}
```

Although the `role` is `user`, nobody typed this text, and `provenance` identifies it as synthetic. The comparison cannot be built from these transcripts. Code should also not assume that the marker is always present, since a session with no available content carries none.